**Deny Connector Request (beta Claude API)**

Deny Connector Request rejects an organization's Connector Request for one directory connector:

```
POST /v1/organizations/connector_requests/{directory_connector_id}/deny
```

Every member waiting on that connector is denied when this beta Claude API endpoint is called. The call can go further with `block`: in that case the connector is also blocked, and the result is that members can no longer ask for it.